**Q: What kinds of callout does the k12-lesson-differentiation skill use, and would a sentence support be one of them?**

The `callout` block in `differentiation.json` has four kinds in Anthropic's k12-lesson-differentiation skill:

```
{type: callout, kind: special|student-task|teacher-note|student-note, label, text}
```

`special` is for the one anchoring fact per artifact, the target standard, typically used once. `student-task` marks any task students do, such as an exit ticket prompt. `teacher-note` is an aside the teacher reads but does not say aloud, like a conferring move or a watch-for. `student-note` is a reminder students read on their worksheet, such as a hint card. A sentence support that students write from is none of these; it is plain text placed near its task.